**Why is the admin console holding a client secret for a desktop app? I've always seen desktop OAuth clients work without one, or register themselves on the fly.**

Google's side makes both shortcuts unavailable. For Claude Desktop on third-party inference, Google's remote MCP servers (BigQuery among them) have no support for dynamic client registration, the mechanism by which an app registers its own OAuth client automatically. You therefore supply a client you created yourself. In addition, Google's token endpoint insists on the client secret even when the client's type is **Desktop app**.

As for storing it: Google does not regard the secret of a Desktop-app client as confidential. That is why the Claude Enterprise Admin Console keeps the secret together with the managed MCP server entry.